**`MemoryVersions.Get` for Bedrock memory stores (Anthropic Go SDK, beta)**

`client.Beta.Bedrock.MemoryStores.MemoryVersions.Get` retrieves one version of a memory from a Bedrock memory store. This beta method in the Anthropic Go SDK calls `GET /v1/memory_stores/{memory_store_id}/memory_versions/{memory_version_id}`. Its arguments are a context, the memory version ID as a string, and an `anthropic.BetaBedrockMemoryStoreMemoryVersionGetParams`. It returns `*anthropic.BetaManagedAgentsBedrockMemoryVersion` and an `error`.

```go
client.Beta.Bedrock.MemoryStores.MemoryVersions.Get(
    ctx context.Context,
    memoryVersionID string,
    params anthropic.BetaBedrockMemoryStoreMemoryVersionGetParams,
) (*anthropic.BetaManagedAgentsBedrockMemoryVersion, error)
```